Notes in Zoho CRM can be created, updated and deleted from Claude with Create_Notes, Update_Notes and Delete_Notes. For users, the available operations are getting them, through Get_Users and Get_User, and updating them, through Update_Users and Update_User. Both groups, seven tools in total, come from the Zoho CRM MCP server in the Claude marketplace.